The gotchas file of the growth-pulse skill, in Anthropic's small-business plugin, warns about recommending more spend on a saturating channel. When spend on a marketing channel rises and cost per lead rises with it, the file says the channel is running out of audience, not scaling. It calls "It's working, spend more" the single most expensive wrong call the skill can make. In its example, paid social leads grew from 29 to 47 only because spend grew, while efficiency collapsed.